**Q: I run deals and have used virtual data rooms for years. I take it Claude's data room access is read-only search?**

A: It goes beyond search. Anthropic's article "Claude for the legal industry" names two MCP connectors for deal rooms and transaction documents. The Datasite connector links Claude to a Datasite virtual data room, where it can set up folder structures, invite users, search documents, track buyer Q&A and audit data room readiness. The Box connector links Claude to content stored in Box, where it can search and access files, query documents, create or update content, and extract metadata fields. Box's existing security and access policies stay enforced while Claude does that work.